**Q: I do marketing for a dealership and I'm curious about turnaround. How fast did Cox Automotive get with website content once it brought in Claude, and did search rankings suffer?**

Cox Automotive's managed services platform reached same-day deliverables for dealer website blog posts and landing pages using Claude, according to Anthropic's case study. The case study says the company cut content creation time while maintaining SEO (search engine optimization) performance. On volume, the platform had generated more than 9,000 client deliverables at the time of the case study. For comparison, the blog posts and landing pages from Dealer.com managed services previously took multiple days to produce manually.